**Q: My build tool already has some log output when I send the first `running` result. Should I include it so Claude has more context?**

Hold it back. With async tools on the Claude Messages API, the first `tool_result` with `status: "running"` should be short. Content that reads like a final outcome can lead Claude to treat the call as finished. Say that the work is still running, give an identifier such as a job ID, and stop there. The build's output belongs in late results, the further `tool_result` blocks that you send for the same `tool_use_id`. Text from sources outside your control should also stay out of that first result.